The Quality Register, titled "<Site>: Quality Register", is the Quality command-center page in Anthropic's Claude for Manufacturing plugin and lists open corrective actions. The `root-cause-capa` skill tells Claude to report it as updated only when the publish returned a URL in that run. Otherwise the page is offered in the conversation with "The Quality Register was not updated: [reason]." The register closes the plugin's Chain 2 workflow. It is also one of two pages that Chain 5 produces from one run; the other, Supply Chain, belongs to the `supplier-quote-request` skill.